Guests texting a hotel's concierge bot wait longer than a question about breakfast hours should take, and the monthly bill looks steep for such simple chats. The developer has tried trimming the prompt word by word.

On Claude Fable 5.1, the primary control for this trade-off is effort, which balances intelligence, latency and cost. There are five levels: `low`, `medium`, `high`, `xhigh` and `max`, and `high` is the default. Start at `high` to get a baseline. Then run the same evals, meaning your own test set of realistic guest messages with a way to score the replies, at each of the other four levels. Compare quality, response time and spend, and choose the level from those results. Latency and cost above what the task warrants are the signal to run this comparison.